**Learning tool calling before adding complexity on the Claude API**

To understand tool calling, the process by which Claude uses developer-built tools, it helps to see it work in a simple case before tackling more complex functionality. A developer building a Claude API application with several tools can get there by writing the simplest tool first and adding the others individually. This one-at-a-time approach is how the reminder project in "Building with the Claude API," a Claude Academy course, works through its three tools.